Anders does all his work inside Emacs, including running Claude Code in the `eat` terminal emulator. He suspects that Claude Code is not recognizing what this terminal can do and is drawing its output differently than in his standalone terminal.

Claude Code auto-detects whether to use synchronized output, and that detection misses some terminals. Emacs `eat` is one example. Version 2.1.129, released May 6, 2026, added the `CLAUDE_CODE_FORCE_SYNC_OUTPUT=1` environment variable to force-enable synchronized output on such terminals. Inside his `eat` buffer, Anders launches Claude Code with the variable set to `1`:

```bash
CLAUDE_CODE_FORCE_SYNC_OUTPUT=1 claude
```

The variable is meant for terminals that auto-detection misses, and it requires Claude Code 2.1.129 or later, which he can check with `claude --version`.